Orchestrating and performing API calls through AWS Lambda functions was the capability Anthropic highlighted for a feature that was still in preview on September 28, 2023. Anthropic stated that its team had been instrumental in building the feature, and listed it among the new experiences that Amazon Web Services (AWS) customers would soon gain access to after Claude's general availability on the Amazon Bedrock service. The feature was Agents for Amazon Bedrock.